**Q: Which github-mcp-server version did Claude Desktop v4.29.0 move to, and do its new write tools run without asking?**

For third-party (3P) deployments, Claude Desktop v4.29.0 (2026-10-27) updated the built-in GitHub connector to github-mcp-server v2.0.2. The new tools that make changes ask before every call by default. There are four of them:

- `update_issue_comment`
- `create_repository_ruleset`
- `custom_properties_write`
- `assign_copilot_to_issue_with_intent`

The last three belong to toolsets that are off by default. With default settings, expect a prompt each time Claude calls one of these tools, such as on every call of `update_issue_comment`.